Tomás, a data scientist and member of his company's "experiments" Workspace, opens the **Data retention** page in the Claude Console. He can see that the Workspace has retention off, but he can't switch it to 30 days, and he wonders whether his browser is misbehaving.

His role is the cause. In a Claude API organization that uses zero data retention, only an Admin, Owner, or Primary Owner of the organization can change a Workspace's data retention setting. Users with other roles who belong to the Workspace are able to view the setting but not alter it. Tomás should ask someone who holds one of those three roles to go to platform.claude.com/settings/privacy, choose the "experiments" Workspace from the dropdown, select "Standard data retention (30-day retention)", click "Save", and accept the terms in the confirmation dialog.